# Design note: description length and feedback for a Claude Code plugin

**Context.** We maintain a Claude Code plugin with several skills, and we need a policy for how long skill descriptions should be and how we learn whether the skills get used.

**Pressure toward shorter descriptions.** Description text feeds the plugin's always-on figure, the tokens it adds to every session in which it is enabled. For plugins in the official marketplace, that figure is visible to prospective users. The **Context cost** section in the `/plugin` details pane highlights its `Every turn:` line once the always-on figure reaches 2,000 tokens or more. Plugins in our own marketplace have no such section.

**Pressure toward keeping them.** Claude Code relies on the description for triggering, since it is what Claude matches a request against. Trimming it can stop the skill from firing.

**Limits on feedback.** Claude Code doesn't report a plugin's usage to its author. The record stays on the machine of each person who installed it. For users whose organization we don't administer and whom we can't ask as teammates, Claude Code gives us no usage signal at all. Inside an organization where we do administer Claude Code, the OpenTelemetry events and the Analytics API count installs and skill activations across every machine. Plugins listed in Anthropic's directory have separate guidance on claude.com, under "Track published plugin usage".

**Decisions.**

1. We shorten descriptions where we can and aim to stay below 2,000 always-on tokens.
2. After each trim, we check triggering with a `tool_used: Skill` grader in the plugin's eval suite.
3. For the organization we administer, we follow installs and skill activations through OpenTelemetry events or the Analytics API.